**Bounding how much an agent can store**

When an agent can write files through an application's storage code, two sizes deserve a limit in production: how large any single file may be, and how large the whole directory may grow. These caps come on top of a guard that rejects paths leading outside the directory. The sample handler in the Claude Cookbook includes the traversal guard but not the size caps, so developers add them when they deploy a backend for the Claude API memory tool, `memory_20250818`.